**Worked example: two cities, one turn of tool calls**

Suppose the Python client from the Model Context Protocol (MCP) tutorial is connected to a weather server. It calls Claude with these constants:

```python
ANTHROPIC_MODEL = "claude-haiku-5-5"
MAX_TOKENS = 10000
MAX_TOOL_TURNS = 10
```

A user asks for the forecast in two cities. The client appends the query to the conversation and sends the conversation, with the tool descriptions, to `claude-haiku-5-5`, which chooses the tools to use, if any. Assume that it requests two calls. The client executes both through the MCP server and only then answers them, together in a single message:

```python
self.messages.append({"role": "assistant", "content": response.content})
self.messages.append({"role": "user", "content": tool_results})
```

Now assume that the second call fails inside the tool. No exception is raised: a failing MCP tool still returns a result, and `result.is_error` marks it as a failure. The client reads that flag and forwards it with `"is_error": bool(result.is_error)`, so the model can try again.

The cycle of choosing tools, executing calls and returning results repeats for as long as the model asks for more, up to `MAX_TOOL_TURNS` rounds. That cap guarantees a return even for a query that never settles, and you can raise or lower it to permit more or fewer rounds per query. The client also inspects `stop_reason`, the field that says why Claude stopped, so that a cut-off (`max_tokens`) or refused (`refusal`) reply is reported instead of being presented as complete. The natural language answer is then displayed.

When the user follows up with "And tomorrow?", the earlier messages are sent again, because the client retains the conversation between queries.